`type: "prompt"` defines a prompt-based hook in Claude Code. Rather than running a shell command, Claude Code sends your prompt and the hook's input data to a Claude model, which makes the decision. The model's only job is to return that decision as JSON, either `"ok": true` or `"ok": false`. This type suits decisions that need judgment instead of deterministic rules. If more capability is needed, the hook's `model` field specifies a different model.

```json
{
  "type": "prompt",
  "prompt": "Check if all tasks are complete. If not, respond with {\"ok\": false, \"reason\": \"what remains to be done\"}."
}
```